Starting a session and continuing one take the same request on the claude-cookbooks hosted research agent from Anthropic: the server creates the session when it does not exist yet and resumes it when it does. Earlier turns are not replayed, since the 200 `text/event-stream` response contains only the new turn's events. A client sends the JSON body shown below to `POST /sessions/{session_id}/messages`.

```
{"prompt": "<user message>"}
```